A systems administrator at a consultancy has to draw a network diagram for the Claude Desktop on third-party (3P) rollout. One arrow is still unlabeled: where do the consultants' prompts go, and which host must be opened for them? The firm routes model calls through its own gateway.

In Claude Desktop on 3P, the perimeter firewall must allow the hosts of the configured inference provider, and conversation content goes to the host whose purpose is model inference. With the Gateway provider, that is the host of the URL set in `inferenceGatewayBaseUrl`.

The administrator reads that setting, labels the arrow with its hostname, and allows the host on the firewall. Because it is a configured URL, it can name a port other than 443. The allowlist exported from the **Egress** section of the in-app configuration window shows such an entry as `host:port`.